`messages` is the list that a manual browser toolset loop extends on every turn (beta, Anthropic Python and TypeScript SDKs, no tool runner). A turn calls `client.beta.messages.create` and appends Claude's content as an `assistant` message. If the response has no calls for the toolset, the loop breaks. Otherwise the calls are handled in order, and their results are appended as a `user` message. Anthropic's example allows ten turns through `MAX_TURNS = 10`.

```python
MAX_TURNS = 10
for _ in range(MAX_TURNS):
    response = client.beta.messages.create(
        model="claude-opus-5-6", max_tokens=1024, tools=[browser], messages=messages
    )
    messages.append({"role": "assistant", "content": response.content})
    # filter the toolset's tool_use blocks into calls
    if not calls:
        break
    # answer the calls in order into results
    messages.append({"role": "user", "content": results})
```